Assurance that customer data would not be used to train models, together with data privacy protections, gave one healthcare company the confidence to adopt Claude through Amazon Bedrock. The company works with protected health information and other sensitive medical data, so security settled its model selection. Anthropic's case study identifies it as Carta Healthcare, which uses Claude for clinical data abstraction, the extraction of registry answers from hospital records.